**Requirements for HIPAA readiness in the Claude Console**

HIPAA readiness has three prerequisites before it can be turned on from the Claude Console on Claude Models on Google Cloud (Anthropic managed):

- The organization has active negotiated pricing with Anthropic.
- The organization has no zero data retention (ZDR) arrangement.
- The person enabling it opens the Console with the `roles/claude.admin` role.

**Warning:** enabling it is permanent. No administrator can disable HIPAA readiness for the organization afterward.